Suppose a coding agent in Claude Managed Agents should now always write tests. A Ruby application supplies the agent's ID positionally, its version as a keyword, and the revised prompt under `system_:`. Because the agent changed, the result carries a new `version`. The beta SDK method that takes these arguments is `client.beta.agents.update`.

```ruby
revised = client.beta.agents.update(
  agent.id,
  version: agent.version,
  system_: "You are a helpful coding agent. Always write tests."
)
puts revised.version
```